**Two effects of archiving a credential**

Archiving does two things to a credential held in a Claude Managed Agents (beta) vault, the store that supplies secrets to sessions. First, it purges the secret. Second, it frees the credential's key, meaning `mcp_server_url` on an MCP credential or `secret_name` on an environment-variable credential. Keys must be unique among a vault's active credentials, so freeing one is what allows a replacement credential to be created with the same value.